# Worked Example: A Team With Partial Evals and Its Own Results Format

Suppose a team runs a conversational product with a router and several subagents. It has a few evals that each test a part, and a results format it wants to keep. It adopts Anthropic's single-agent-loop-kit, whose Step 1, Baseline, scores the current system so later changes have something to beat. The skill directs Claude to reuse the team's evals and build only what is missing.

What is missing here is a shared end-to-end set. After getting the person's answers on a safe entry point and real requests, Claude hands off to `/claude-api build-eval` and describes the existing evals, so they are adapted and extended instead of rebuilt. The request asks that each subagent be covered roughly in proportion to its traffic. It also asks for a task for every chain of subagents that the kit's inventory lists under `chains_with` and its coupling map shows in production, because shared context matters most there. Since the product is conversational, multi-turn tasks are included.

The team's format can stay. A small adapter emits the rows the kit expects, and this command lists the fields `compare.py` reads:

```
python3 <skill folder>/scripts/compare.py --help
```

The rows, one JSON row per task and rep, follow the pattern `.claude/hillclimb/<flow>/<variant>/results.jsonl`. `<flow>` can be any short name for the eval. If the team picks `support` and runs the unchanged system as variant `baseline`, the results land at:

```
.claude/hillclimb/support/baseline/results.jsonl
```

The folder `.claude/hillclimb/support` is then the "flow dir" passed to `compare.py`. This is the layout that `/claude-api build-eval` writes and that `scripts/compare.py` and `/claude-api hillclimb` read.